On Microsoft Foundry, the MCP connector is reached through the Messages API. The connector is the Claude feature that connects to remote Model Context Protocol (MCP) servers without a separate MCP client. Its Foundry status is beta, and it covers all models. Managed Agents is not a listed API for the connector on Foundry, unlike on the Claude API, Claude Platform on AWS, and Claude Models on Google Cloud (Anthropic managed), where both APIs are listed.